# Troubleshooting: Claude Desktop on 3P still contacts Anthropic after the keys are set

**Symptom: regular requests to `api.anthropic.com` from a console-managed device.** This is expected when Claude Desktop on third-party (3P) receives its configuration from the Enterprise Admin Console. The app downloads that configuration from `api.anthropic.com` at every launch and at each configuration check, which runs every 10 minutes by default. Setting every key that turns off a connection to Anthropic doesn't stop these requests.

**Symptom: requests to the same host every few minutes while someone uses the app.** Look at the organization's **Report desktop usage to this organization** switch. While it is on, a console-configured app sends usage analytics counts to `api.anthropic.com`, even with all of those keys set.

**Symptom: traffic to `claude.ai` or `downloads.claude.ai`.** A console-configured app contacts `claude.ai` at user sign-in. From Claude Desktop 20.10192.0 onward, it also fetches the model catalog, which labels the model picker, from `downloads.claude.ai`. The console offers no key to turn the catalog off.

**Symptom: you can't find where to change telemetry for console-managed devices.** Open the console's **Telemetry & updates** page, which turns each telemetry category on and off.

**Symptom: a restart prompt appears after you set a telemetry key to `true`.** In Claude Desktop 20.24353.0 or later, the prompt doesn't mean that the change is waiting for a restart. After `disableEssentialTelemetry` or `disableNonessentialTelemetry` becomes `true`, the open app ends that category's reports shortly after its next configuration check. Claude Code sessions that are already running on the device follow `disableNonessentialTelemetry` too.